**Device-code bootstrap mode in Claude Desktop**

Device-code mode makes the bootstrap server, the HTTPS endpoint that returns a user's Claude Desktop configuration, act as the authorization server too. The MDM profile sets only `bootstrapUrl`. From there the app discovers the authorization endpoints through RFC 8414 and runs an RFC 8628 device-code grant. The resulting bearer token is reused for inference under two conditions: `inferenceGatewayBaseUrl` shares the origin of `bootstrapUrl`, and `inferenceCredentialKind` is `interactive`. When both hold, the user signs in once for the configuration fetch and for inference.